**Q: Flags, `NO_COLOR`, `FORCE_COLOR`: what's the pecking order for colored output in `ant`?**

For the Claude API's `ant` CLI, the rules are these:

1. By default, standard output is colored only when it goes to a terminal.
2. `--color` turns color on and `--no-color` turns it off. Either flag overrides the `NO_COLOR` environment variable.
3. Neither flag overrides `FORCE_COLOR`.

```bash
NO_COLOR=1 ant models list --format json --color
```

That command prints in color, because the flag beats `NO_COLOR`. The third rule is the one that surprises people: where `FORCE_COLOR` is set, `--no-color` can't overrule it, so remove the variable from the environment if you want the flag to decide.